**Admin changed our Google Cloud sharing policy five minutes ago so I could link a project in Anthropic's Verification Portal. Same "do not belong to a permitted customer" error. Did the change not work?**

Five minutes is too early to tell. A change to a domain-restricted sharing policy can take up to 15 minutes to apply, so give it that long and then run the command again.

The policy explains the error. Domain-restricted sharing allows IAM grants only to members of your own Google Cloud organization. Linking a project involves granting a role to Anthropic's verifier service account, and the policy can block that grant until your organization admins let the project make it. The same block can also appear as "not in permitted organization".